MCP servers are the means by which Claude Code connects to internal tools, data sources and APIs that it otherwise can't reach. According to Anthropic's May 14, 2026 article on large codebases, the most sophisticated teams built MCP servers that expose structured search as a tool Claude can call directly. Other teams use them to link Claude to internal documentation, ticketing systems or analytics platforms.